On a mobile app team, each developer has tuned an AI helper that only its owner uses. When one of them goes on leave, the QA lead finds that nobody else can pick up that setup, and he looks for a company that moved such helpers from single owners to whole teams.

Mercari is an example, according to the description of Yu Nakai's Code w/ Claude 2026 session. At Mercari, expertise had become trapped in individual chat logs. The company built Agent-Spec Driven Development (ASDD) and an Agent Harness, and the description credits this work with "turning individual-bound agents into team-shared ones across the SDLC." SDLC stands for software development life cycle, which is the scope given for the change. The session is titled "Toward human-on-the-loop: How Mercari is transforming our software development into AI-native."